Must roles strictly alternate in a request to the Claude Messages API? They need not. Picture code that appends some background material as one `user` entry and a question about it as another, with no `assistant` entry in between. The request is accepted, and the API merges the adjacent entries into one turn. The rule at work is that consecutive messages with the same role are allowed.